**Design note: why Claude Code refuses network paths as working directories**

*Behavior.* Claude Code doesn't add a network path as a working directory. Before v2.1.257, it accepted such a path when the path was reachable.

*Reasoning.* A lookup of a network path can contact the host that the path names, and on Windows that contact can send the host your credentials. Claude Code therefore rejects the path without looking it up.

*Scope.* Refused paths include the following:

- UNC shares, such as `\\server\share`.
- Automount paths, such as `/net/<host>`. The exception is a session launched from a directory under that host's automount, and reads under the automount still go through the network path check.
- Local paths that lead to a network location through a symbolic link or junction.

Two forms are not counted as network paths: mapped drive letters and `\\wsl$` paths.

*Visibility.* How you learn of the refusal depends on when you supply the path. Running `/add-dir` with a network path prints the message directly:

```text
\\server\share is a network path, which cannot be added as a working directory. On Windows, map the share to a drive letter and pass it at launch with --add-dir (a drive letter added mid-session does not yet carry remote-read trust).
```

A path supplied at startup, through the `--add-dir` flag or the `permissions.additionalDirectories` setting, doesn't stop the launch. Claude Code starts without that directory. In an interactive session nothing appears at startup, since the message is written to the debug log alongside the other startup warnings.